**We're porting our self-hosted worker from TypeScript to Python, maybe Go later. Will stuck MCP calls time out the same way?**

*We use Claude Managed Agents with a wrapped MCP server and have never set a timeout on the MCP client.*

No, expect a much longer wait after the port. In Claude Managed Agents (beta), the backstop that turns a hung wrapped MCP call into an error tool result varies by SDK when the MCP client has no timeout:

- **TypeScript:** the MCP SDK's default request timeout fires after about a minute.
- **Python:** the worker's tool call limit fires after 325 seconds.
- **Go:** the worker's tool call limit also fires after 325 seconds.

A hang that your TypeScript worker ended in about a minute lasts over five minutes in Python or Go, unless you set a shorter timeout on the MCP client.